**What a tenant-level Compliance API key returns**

A tenant-level key for the Claude for Government Compliance API, created in the tenant admin portal, returns the audit events of every organization in the tenant. It also returns tenant-level activity, such as changes to single sign-on, to the list of tenant administrators and to tenant-wide settings. Events that belong to no single organization arrive with both `organization_id` and `organization_uuid` set to `null`.